`vault.archived` and `vault.deleted` are webhook events in Claude Managed Agents (beta) that fire when a vault, one end user's collection of credentials, is archived or deleted. Each comes with per-credential events. Archiving a vault also emits `vault_credential.archived` for each underlying credential, and deleting a vault also emits `vault_credential.deleted` for each. Those credential-level events fire on direct archival or deletion of a single credential too.